**Q: Help me settle an argument. If we cut Claude Opus 5 from `high` to `low` effort, we save tokens, so the answers users read must shrink too. Right?**

The savings are real, but the second half doesn't follow. On Claude Opus 5, the effort parameter governs how much the model thinks, and how much it says is a separate matter. Dropping to `low` or `medium` is the primary way to reduce token cost and response time, wherever your evals show that quality holds. That drop can shrink the thinking volume while the visible reply stays about as long, because lower effort does not reliably shorten it.

Length has to be requested in the prompt, with a line such as:

```text
Keep responses focused, brief, and concise.
```